When only one eval run exists for a given Claude model and effort level, a developer still needs something dependable to read from it. A score that lands a point or two above another configuration is weak evidence, as sampling noise can produce such a gap. What holds up is how many thinking tokens the model actually spent, how many output tokens it produced and how many tool rounds it took on each case. Those counts are the run's telemetry.